On Monday, Hana, a backend developer, finds that nothing in her Claude app will start: not a chat, not a task, not a coding session. Her company rolled out a new threat-protection agent to laptops over the weekend, and she has already reinstalled the app twice.

Hana uses Claude Desktop on third-party (3P), the standard Claude Desktop application with a managed configuration that activates third-party inference mode. Endpoint security software on a device can block chats, tasks, and Code sessions in Claude Desktop on 3P, so the new agent is a cause worth checking before another reinstall.

Her administrator should open the troubleshooting guide for the symptom "Endpoint security software blocks chats, tasks, and Code sessions." To involve their Anthropic representative, they can open **Help → Troubleshooting → Generate Diagnostic Report** in Claude Desktop on Hana's laptop, click **Export to file**, and send the saved `.zip` file.